Comparing named brands or topics among young consumers can be done side by side from Claude. Each name gets its mention count, its number of unique respondents, an age/gender/state breakdown and a sample of verbatim responses. Brand and research teams get this analysis from the Cafeteria connector for Claude, which works on the responses from Gen Next (Cafeteria's name for young consumers) that their organization can access through a Cafeteria account.